Developers who would rather not look after a static API key can give the `ant` CLI a short-lived OAuth token for the Claude API instead. A browser window handles the sign-in, and the resulting token is kept in a stored profile; the command for this is `ant auth login`. A remote machine may have no browser to open. There, the terminal can display the authorize URL and take the code as input, which is the job of this variant:

```sh
ant auth login --no-browser
```